**Q: I'm new to Zoom's Video SDK on Windows. How do I create the object that handles audio or chat? I can't find a constructor anywhere.**

You aren't meant to construct one. The singleton hierarchy guide in the Video SDK skill of the partner-built Zoom plugin (in Anthropic's `anthropics/knowledge-work-plugins` repository) describes the Zoom Video SDK as a service locator pattern. The SDK is a tree of singletons, meaning shared single instances, and you reach a feature by starting at the root SDK object, `IZoomVideoSDK`, and navigating down to it. In the guide's words: "You don't construct objects; you traverse to them." Starting your camera, for example, means walking from the root to the video helper:

```cpp
sdk->getVideoHelper()->startVideo();
```

Audio and chat work the same way, through `getAudioHelper()` and `getChatHelper()`.